**Q: What would a full deploy skill look like in Claude Code? I want to type one command and have the tests, build and release happen in order.**

This `SKILL.md` gives Claude those steps:

```yaml
---
name: deploy
description: Deploy the application to production
context: fork
disable-model-invocation: true
---

Deploy the application:
1. Run the test suite
2. Build the application
3. Push to the deployment target
```

It is an example of task content, which means step-by-step instructions for a specific action. The numbered list covers testing, building and pushing to the deployment target. In the frontmatter, `context: fork` runs the skill in its own subagent context, and `disable-model-invocation: true` prevents Claude from triggering it automatically. You start it by typing `/deploy`.